**My project tag report shows $200 for CC-4410, but someone also tagged a $50 chat with that code. I assumed any tag report would add it. Is this a bug?**

No, that is how a report by project tag works. It counts project tags only, so with a project whose `cost_code` is `CC-4410` costing $200 USD, it shows $200 USD for that code. The $50 USD chat sits outside the project, and the report lists its cost with no value.

To get the combined figure, request a Usage and Cost Analytics API report that includes chat and session tags, the labels on work outside claude.ai projects. That report gives `CC-4410` a total of $250 USD. It is in beta for eligible Claude Enterprise organizations.